A report of Claude Enterprise activity per RBAC (role-based access control) group should be keyed on `rbac_group_id`, not on the human-readable label. In results from `GET /v1/organizations/analytics/users`, the Claude API's List User Activity endpoint (API key scope `read:analytics`), the label accompanies the identifier only where name resolution is available, and it comes back null for a deleted group or one whose name could not be resolved. That display-name field is called `rbac_group_name`.